# A conversation about LiteLLM routes and long thinking

Two engineers look at a service that streams Claude Opus 5.6 through the LiteLLM gateway's `/chat/completions` route with `display: "summarized"`, the setting that returns a summary of Claude's reasoning.

**Mara:** Hard prompts time out before any text shows up. Can we make the summary stream during thinking, so text keeps flowing?

**Dev:** Not on Claude Opus 5.6 or Claude Sonnet 5.6. There's no request setting for it. You get a stretch with no text, and then `thinking_delta` events bring the summary once that block's reasoning is done.

**Mara:** So the connection is silent the whole time?

**Dev:** Not from the Claude API's side. It keeps the stream open with events that have no text, like empty `thinking_delta` events. LiteLLM's OpenAI-format routes drop those, and `/chat/completions` is one of them.

**Mara:** We could stop showing summaries in the product.

**Dev:** That wouldn't protect us. The timeout can hit apps that never display a summary, because the empty events are dropped either way.

**Mara:** What does fix it?

**Dev:** Any one of three changes. We raise our client's timeout, we call LiteLLM's `/v1/messages` route, or we change the proxy.

**Mara:** Several of our clients are written against the OpenAI format, and I'd like to leave them alone.

**Dev:** Then the proxy setting fits, since we run a LiteLLM proxy. In its configuration file, under `litellm_settings`, set `sse_keepalive_ping_interval_seconds` to `15`.

**Mara:** And the new service we haven't written yet?

**Dev:** It can use `/v1/messages` from the start.